**The meeting details kept after a Zoom meeting is created**

After Zoom creates a meeting, the Zoom plugin's example code keeps eight values from the API response. The meeting itself is described by `id`, `topic` and `start_time`. Two links, `join_url` and `start_url`, come along with `password`, and the host appears as `host_id` and `host_email`. A caller can read them from the returned object:

```javascript
const meeting = await createMeetingForUser(userId, meetingInfo, accessToken);
console.log(meeting.join_url, meeting.start_url);
```

The function returning this object is `createMeetingForUser`, in the user-and-meeting use case of the Zoom plugin in Anthropic's knowledge-work-plugins repository.